The legal-hold skill of Anthropic's litigation-legal plugin (claude-for-legal repository) gates the release of a hold on who is using it. It reads `## Who's using this` in `~/.claude/plugins/config/claude-for-legal/litigation-legal/CLAUDE.md`. If the role is Non-lawyer, it asks whether an attorney has reviewed the release. If not, it generates a one-page brief for an attorney covering matter status, why release is proposed now, related-claim, appeal and statute-of-limitations exposure, custodian impact, what could go wrong and what to ask. The release notice is not sent without an explicit yes.